**Matching mailbox and calendar tasks to a permission**

An administrator deciding what Claude Desktop may change through the Claude for Government Microsoft 365 connector can start from the task. Responding to a calendar event, or creating, updating or deleting one, calls for `Calendars.ReadWrite`. Setting up automatic replies, creating or deleting the member's mail rules, and managing categories all fall under `MailboxSettings.ReadWrite`. Work on individual messages is different: writing, editing or deleting drafts, trashing, restoring or deleting messages, changing read or unread status, and putting a category on a message or taking it off all come from `Mail.ReadWrite`.